Animators submit jobs to a render farm with a command-line tool, often from a studio machine that they reach over SSH. The browser is on the animator's laptop, so the login redirect never reaches the tool. A teammate proposes a prompt: "Paste the address from your browser here."

Sign in with Claude, which is in beta, prohibits that prompt. An app must never let anyone paste in the callback's URL or a code taken from the callback.

A desktop or CLI app can use a local redirect URI, so the tool receives the callback itself and checks `state` and `iss` there. For the SSH case, the animator forwards the port of that local redirect URI, which lets the browser's redirect arrive at the tool on the remote machine. The tool's login instructions should ask for the port forward in place of a paste.